The slow-command reminder, text asking Claude Opus 5.6 to make long tests, builds, and scripts finish sooner, performs differently depending on where it is placed. Sent as a system message after a command exceeds 15 seconds (up to once per minute), it cut average time by about 15 percent in Anthropic's testing, with similar quality and slightly higher cost. Put in the system prompt instead, the same text helped less, saving about 8 percent.